Asking an agent to "cover demand charges" or report "named-operator economics" leaves a reviewer little to reject. Requiring "a $/kW figure or a % of operating cost", and "the SEC filing itself, not a press release", gives the reviewer a test. A Claude Cookbook run (default model `claude-sonnet-5-5`) showed the difference: two flawed drafts of an EV fast-charging brief were sent back under the strict wording and would have passed under the loose wording alone. Checkable lines like these belong in the rubric of an Outcome, which a separate grader agent applies in the Claude Managed Agents beta.